**A teammate told me `agent-memory-2026-07-22` is mandatory for every memory store request, everywhere. Does that include Amazon Bedrock?**

Bedrock is the exception. When you call memory stores for Claude Managed Agents (the beta feature for memory that outlasts a session) through Amazon Bedrock, the beta header is `managed-agents-2026-04-01`. Leave `agent-memory-2026-07-22` off those requests entirely. Your teammate's rule is correct for the three other platforms that offer memory stores: the Claude API, Claude Platform on AWS and Claude Models on Google Cloud (Anthropic managed). Watch the two AWS names, since Amazon Bedrock and Claude Platform on AWS are separate platforms with different headers for memory store calls.